**Deciding which headers a proxy should pass along**

Lena maintains the gateway that her company's services use to reach the Claude API. It strips any header that isn't on an allowlist, and a team now wants to look up its scheduled agents through it. She needs to know which Anthropic-specific headers that lookup can carry.

The lookup is Get Deployment (`GET /v1/deployments/{deployment_id}`) in the Managed Agents beta, which retrieves a deployment, a configured instance of an agent. It accepts three optional headers:

- `anthropic-version`, a string
- `anthropic-beta`, an array of AnthropicBeta values
- `anthropic-workspace-id`, a string

Anthropic's example requests set the first two like this:

```
anthropic-version: 2026-10-21
anthropic-beta: managed-agents-2026-04-01
```

Lena allows all three names. She also keeps `Authorization`, since the example for `api.anthropic.com` authenticates with `Authorization: Bearer $ANTHROPIC_API_KEY`.